**`API_FORCE_IDLE_TIMEOUT` on versions before v2.1.328**

`API_FORCE_IDLE_TIMEOUT`, set to `0`, is the fallback for `Request timed out` errors on a slow network or proxy when Claude Code is older than v2.1.328 and can't be updated. Other steps come first. Raise `API_TIMEOUT_MS`, the request timeout in milliseconds. If the request still times out, update to v2.1.328 or later and set any environment variable that the next timeout message names.